Judging how much an event matters to a lawsuit requires knowing the pivot fact and the key facts of the case, so those have to be read before any significance tag is assigned. When working in `--documents` mode, Claude is instructed to take them from the configuration's `## Case theory` section, and when working in `--matter` mode, from `matter.md`. These directions appear in Step 5, the significance-tagging step, of `/chronology`, a timeline-building skill in the litigation-legal plugin that Anthropic publishes in its claude-for-legal GitHub repository.